Renata runs dispatch for a small furniture delivery company. Her day revolves around addresses, drive routes and road congestion, and she already uses Claude for other work. She wonders whether location data can be connected to it directly.

The Claude marketplace has a plugin for this called TomTom Maps, found at claude.com/marketplace/plugins/tomtom-maps. Its one-line description reads "TomTom maps, routing, geocoding & traffic data", which matches the kinds of information a dispatcher handles. Geocoding here means turning an address into map coordinates. To get the plugin, Renata opens that marketplace page and uses its "Add to Claude" link, which opens in a new tab.